Totals of 45, 70, 95, 120 rise by a constant 25 each time (first differences 25, 25, 25). A wrong-answer choice claiming "the total paid does not increase by the same amount every time" is therefore false for that table, and a student using the additive test would pick a different option. Simply reading the choice hides the flaw; writing out the differences reveals it. This is the worked example of a Gate B failure in k12-check-for-understanding, a skill in Anthropic's GitHub repository anthropics/k12-teacher-skills.